**Q: If the same option comes out on top however we reasonably shift the weights, I assume the memo can just call it a solid recommendation. Correct?**

Correct. To check whether a trade study's winner changes, the trade-study-report skill in the Claude for Manufacturing plugin recomputes the ranking at each weighting in the plausible range, meaning the range of criterion weights a reasonable reviewer would actually consider. When the same option wins throughout, the skill calls that "a strong, defensible recommendation" and says the memo should state it plainly. The condition matters: the plain statement is earned by winning at every weighting in that range, not only at the weights originally typed in.